`S3SessionStore` is the class in the Claude Agent SDK for Python's S3 reference adapter, imported from your own copy of the file because it is not packaged. `boto3` is not a dependency of `claude-agent-sdk`, so run `pip install claude-agent-sdk boto3`. Passing the store as `session_store` mirrors messages to S3 automatically:

```python
import anyio
import boto3

from claude_agent_sdk import ClaudeAgentOptions, ResultMessage, query
from my_project.stores import S3SessionStore  # your copy

store = S3SessionStore(
    bucket="my-claude-sessions",
    prefix="transcripts",
    client=boto3.client("s3", region_name="us-east-1"),
)


async def main() -> None:
    async for message in query(
        prompt="Hello!",
        options=ClaudeAgentOptions(session_store=store),
    ):
        if isinstance(message, ResultMessage) and message.subtype == "success":
            print(message.result)


anyio.run(main)
```